The rules helper for a board game café settles disputes between players, and its developer has spent days adding "think harder" in capital letters to prompts for `claude-opus-5-6`. Tangled rulings still come back rushed.

On the Claude API, this behaviour belongs to adaptive thinking, where Claude determines per request whether to reason and for how long. The setting to choose before any prompt wording is effort. It is the main control, and it moves two things together: how often Claude thinks and how deeply. The levels are `low`, `medium`, `high`, `xhigh` and `max`.

One assumption must stay out of the café's code. Raising effort makes thinking more likely, but no level guarantees a thinking block, and that includes `max`. The code that displays a ruling has to work whether or not the response contains one.